A web administrator at a museum is reading through the tools of a publishing plugin before her colleagues start using it with Claude. She notices several names containing the word "Tag" that look nearly identical, and she wants to know whether they are duplicates.

They are matched pairs. The Spacefast plugin in the Claude marketplace has tag tools at two levels: the Space, which is what a team publishes and manages in Spacefast, and the team. Three actions each appear once per level:

```
applySpaceTagConfig       applyTeamTagConfig
approveSpaceTagRevision   approveTeamTagRevision
abandonSpaceTagRevision   abandonTeamTagRevision
```

The left column carries `Space` in the name and the right column carries `Team`. The apply tools end in `TagConfig`, while the approve and abandon tools end in `TagRevision`. That makes six tag tools across these three pairs.